`${CONFLUENCE_BASE}` is the variable that the confluence-api skill's reference, in Anthropic's claude-tag-plugins repository, uses for the root of every Confluence Cloud REST request. It holds the site's `/wiki` root, for example `https://your-domain.atlassian.net/wiki`. Requests to it carry a Basic authorization header built from an email and API token, an `Accept` header, and, when there is a request body, a `Content-Type` header:

```
Authorization: Basic <base64(email:api_token)>      # curl -u handles this
Accept: application/json
Content-Type: application/json                      # on any request with a body
```